**Can Workload Identity Federation rules live in version control?**

*I've been configuring issuers, federation rules and service accounts for Claude Platform one at a time. I want them reviewed in pull requests like the rest of our setup.*

Yes, through Anthropic's Terraform provider, which launched in beta on December 3, 2026 so that Claude Platform resources could be managed as code. Install it from the Terraform Registry with this source address:

```
anthropics/anthropic
```

The resources you listed are all among the organization resources it manages: service accounts, Workload Identity Federation issuers, and federation rules, along with workspaces. The same provider handles Claude Managed Agents resources too, such as agents, environments, vaults, and skills, so both groups can sit in your Terraform code.